**Q: Sandboxed command finished, 0-byte read-only files still in my repo. Where do I start?**

Begin with `claude doctor`. Those files are sandbox mask files: placeholders that Claude Code's Bash sandboxing can put at denied paths on Linux and WSL2 while a sandboxed command runs. When they remain after the command ends, go to the folder where the session started and run:

```bash
claude doctor
```

That is the first step; the second is to remove the leftover mask files. Removing them is worth doing, because a leftover placeholder can make it impossible to create a file or folder with the same name, and the problem can carry over into later Claude Code sessions until the placeholder is deleted.